**The `betas` option in the Claude Agent SDK for TypeScript**

`betas` was added in version 0.1.58 of the Claude Agent SDK for TypeScript as the option for enabling beta features. At that version it supported the value `'context-1m-2025-08-07'`. This value enabled a 1M token context window, and it applied to two models: Sonnet 4 and Sonnet 4.5.